**The "Move" and "Move your projects" buttons for Claude Design**

"Move," in the "Claude Design lives here now" banner, and "Move your projects," above the list, start a move of several standalone Claude Design projects. Both are on the Artifacts page in Claude on the web; people in more than one organization should select the right one first. Most people then choose from their own projects, templates, and design systems. If neither button shows, choose "Move from standalone…" or "Move" in the Claude Design menu. The "…" button on the Design tile opens it, or, with no such tile, the "…" button at the page's top right.